**Surely Argo CD would refuse to sync MCP tunnel chart 3 onto an old chart 2 install?**

Don't count on it. With Argo CD, or when you apply `helm template` output, nothing prevents Helm chart 3 from replacing a research preview install of chart 2. So never deploy chart 3 over such an install.

Before preparing a Claude Enterprise MCP tunnel upgrade, compare the install you're about to name with the list of earlier versions to make sure it isn't on chart 2. A tunnel whose page shows "This is a beta tunnel" can't be upgraded in place. Replace it by setting up a new install next to the old one under the name `mcp-tunnel-3`, and leave the old install's chart alone.